**A tour of the eval directory in a Claude Code plugin**

`claude plugin eval` (Claude Code v2.1.269 or later) finds everything a suite can contain under one directory, `evals/` unless the plugin author configured another. Its contents include test cases, MCP mocks and mock recordings.

**Cases.** Each case has its own directory, recognized by the presence of `prompt.md` or `case.yaml`. Directories that aren't cases can hold cases as a group.

| Path in a case | Role |
| :- | :- |
| `prompt.md` | Case and run fields in frontmatter, the prompt in the body |
| `case.yaml` | Optional; `context.*` fields, or the entire case |
| `graders/<name>.md` | One pass/fail check per file; type and options in frontmatter, rubric in the body |
| `mocks/` | Optional; mocks limited to this case, laid out like the suite-wide ones |
| Other files | Fixtures, scripts and transcripts referenced by `case.yaml` |

**Suite-wide mocks.** The optional `evals/mocks/<server>/` directory holds mocks for one MCP server across the suite.

| Path | Role |
| :- | :- |
| `<tool>.md` | One mocked tool, whose body is the result |
| `_server.md` | Optional; a single agent answering several tools |
| `_tools.json` | Optional; a saved `tools/list` response with real descriptions and schemas |
| `fixtures/` | Files inserted with `{{file:fixtures/...}}` |

**Recordings.** Answers from agent mocks appear in two places. Clean runs save them to `evals/results/<timestamp>/mock-recordings/`, alongside `ADOPT.txt`. Recordings that have been adopted are kept in `evals/mocks/.replay/<server>/`, and those need no model call to answer.